An email saying that risk detection paused an agent in self-hosted Claude Managed Agents traces back to recent flagged sessions. The ones that count are rated **High risk** and were created within the last 24 hours, and any that an administrator dismissed are excluded. Risk detection, which reviews agent sessions for risky acts, calls this behavior automatic pause, and enabling it is an administrator-only action.